A real estate portal runs every new property listing through Claude, and the volume is large. One prompt currently pulls out the room details, picks a property category and writes a short blurb. A developer spot-checking the results finds that some listings come back with all three parts done the same way while others drift, and she has been fixing them by hand.

For a workflow at this scale, chaining prompts is the recommended approach. In a chain, the work is divided so that each prompt sent to Claude handles only one subtask. The benefit is fewer inconsistency errors across scaled workflows, which is exactly the symptom that the portal shows. She can split the job into an extraction prompt, a categorization prompt and a blurb prompt, and run each listing through them in turn.